Fitting an agent to one specific role on a financial services team raises three questions: which workflow should come first, which tools and data the agent needs connected, and at what point it should hand work back to the person. Anthropic addresses these decisions under the heading of scoping an agent to a role, a subject taught in its on-demand webinar "Claude for Financial Services: Putting agents to work."